**Briefing: What `admin` Changes in Zoom's Classic Webinar and Whiteboard Scopes**

Many of Zoom's classic OAuth scopes, the named permissions that an app holds for API calls, come in a plain form and a form containing `admin`. The points below follow the classic scopes reference in the oauth skill of the partner-built Zoom plugin, published in Anthropic's knowledge-work-plugins repository.

**Same APIs, wider description.** In several pairs the API list stays fixed and the wording moves from one user to many.

- `webinar:read` is "View your webinars" and `webinar:read:admin` is "View all user Webinars". Each lists the same 19 APIs.
- `whiteboard:read` is "Get my whiteboard(s)" and `whiteboard:read:admin` is "Get account's whiteboard(s)". Each lists List all whiteboards and Get a whiteboard.
- `webinar_token:read:local_recording` shows an app a user's local recording webinar token information, while `webinar_token:read:admin:local_recording` shows it for an account's users. Each lists Get a webinar's join token for local recording.

**Same APIs, same description.** `webinar:write:sip_dialing` and `webinar:write:admin:sip_dialing` both read "Get CRC dial string with passcode", and each has one API, Get a webinar SIP URI with passcode.

**Admin form only.** `webinar_token:read:admin:local_archiving` ("View local archiving webinar token information") has no plain counterpart in the reference. Its API is Get a webinar's archive token for local archiving.

**Different APIs.** The pattern of matching lists does not hold everywhere. `whiteboard:write` ("Update or trash my whiteboard") lists Create a new whiteboard and Delete a whiteboard, whereas `whiteboard:write:admin` lists Update whiteboard basic information and Delete a whiteboard.